The Anthropic SDK for Rust's Individual Contributor License Agreement v2.2 states that it "does not change your rights to use your own Contributions for any other purpose." A Contributor who signs it grants a license to Anthropic, PBC and to recipients of software that Anthropic, PBC distributes. Apart from that license, the Contributor reserves all right, title and interest in and to their Contributions.